**Additional check questions in manual Reader Testing**

Anthropic's doc-coauthoring skill gives three extra questions for manual Reader Testing, where the user tests a document in a fresh Claude conversation called Reader Claude:

- "What in this doc might be ambiguous or unclear to readers?"
- "What knowledge or context does this doc assume readers already have?"
- "Are there any internal contradictions or inconsistencies?"

Afterward, the authoring Claude asks the user what Reader Claude got wrong or struggled with and loops back to refinement for any problematic sections.